A technical lead inherits three Zoom integrations written by different contractors. One project handles webhooks, another embeds meetings, and each uses its own names for credentials. She wants one place that lists the usual names so the team can agree on them.

The Zoom plugin, kept in the `partner-built` folder of the anthropics/knowledge-work-plugins GitHub repository, has such a list. Its general skill includes a reference file titled "Cross-Product Environment Variables (Hub)", located at:

```
partner-built/zoom-plugin/skills/general/references/environment-variables.md
```

The file is meant as a normalization map: a table of common `.env` keys, the Zoom products that typically use each one, and where each value is found. It does not hold product-specific details. For those, the lead opens the `references/environment-variables.md` file inside the relevant product skill, such as `webhooks`, `meeting-sdk`, `oauth`, `phone` or `probe-sdk`.